# Timeline of an `openshell/` session and where it can break

The `openshell/` demo is one of the self-hosted sandbox demos in anthropics/claude-quickstarts. It runs each Managed Agents session in an NVIDIA OpenShell sandbox confined by `policy.yaml`.

**Before any session.** `./start.sh` exits before building the image if no OpenShell gateway answers. The gateway is configured in `~/.config/openshell/gateway.toml`, a file that begins with `[openshell]` and `version = 2`. Linux users read its log with `journalctl --user -u openshell-gateway`.

**A session is claimed.** The host poller hands the work to `on-work.sh`, which pipes a per-session token to the worker over stdin. An environment that issued no such token would leave the sandbox without a credential. The script then logs `carried no per-session secret` and exits 1, as it also does in `docker-memory/`, where memory needs that token. The demos' runbook says to use the `docker/` demo on that environment.

**The agent runs.** The session can stall in `running` after the log shows `tool 'repl' not owned by this runner`. If nothing follows, the agent lacks the pin `tools: [{type: agent_toolset_20260401}]`. The file in `agents/` includes it, and a hand-made agent may not. An occasional `repl` line from a pinned agent that keeps working is fine.

**While the session is live.** The gateway should not be restarted now, because a restart stops every running sandbox.

**The worker exits.** The last log line reads `[on-work] session=sesn_... worker exited rc=0, stopping shs-...`. Once no session is live, the gateway can be restarted as the runbook advises.